A PDF referenced by a `url` source or a `file` source can't be measured ahead of time in that form. To get an input token estimate for the document, send its contents as base64 instead, and make sure it meets the PDF requirements that the Messages API sets. Base64 is the PDF format supported by the Claude API's token counting endpoint, which Python code calls as `client.messages.count_tokens`.